Jonas has ten minutes between taking over the pager and his first meeting. He needs two answers: what is likely to wake him up, and what he should touch first.

Two lines of the weekly message defined by the `handoff` skill in Anthropic's On-Call Kit answer those questions. The skill is the instruction file Claude follows when writing the note for the incoming on-call.

"Watch this week" lists the 1–3 things most likely to page him. Each comes with why, plus a link to its pattern, which is either a `lessons.md` tag or a reference file. "Start here" names the single highest-priority open item, with its current state and next action.

Jonas can read those lines in the channel, begin on the named next action, and open the linked full doc later for the per-incident detail.